Hyperstable helical bundles resist proteolysis in practice, so a tally of protease sites in a designed binder is not a prediction; it gives the lab a flag list for its protease/serum assay. A site is included only when DSSP places it in loop/coil and its relative solvent-accessible surface area exceeds 30%. Four enzymes are covered: Glu-C (after E), Asp-N (before D), chymotrypsin (F/W/Y/L) and trypsin (K/R not before P). That is how the developability reference of Anthropic's Binder Gauntlet skill, in anthropics/life-sciences, handles protease exposure.